**Compaction and tool-result clearing lose different things**

Compaction and tool-result clearing both shrink an agent's context window on the Claude API, but each gives up information in its own way. Tool-result clearing drops old tool results wholesale, so their content is gone until the agent fetches it again with another tool call. Compaction replaces older conversation with a summary, which keeps the substance in compressed form and loses the verbatim detail. After clearing, none of an old file's text remains in context; after compaction, its main points usually remain but its exact wording does not.